Marcus, a site reliability engineer, keeps losing track of which row is highlighted when Claude Code shows a list to choose from. He also wants the box that asks for his approval to stand out, and he would like the memory markers in a calmer shade.

Each of these has a token in a Claude Code custom theme, the JSON file in `~/.claude/themes/` that overrides individual colors. The `suggestion` token colors autocomplete suggestions and also the selection highlight in pickers, so one value changes both. The `permission` token colors permission prompt borders. The `remember` token colors memory and `CLAUDE.md` indicators.

```json
{
  "name": "Ops",
  "base": "dark",
  "overrides": {
    "suggestion": "#facc15",
    "permission": "#fb7185",
    "remember": "#a5b4fc"
  }
}
```

Marcus saves the file, runs `/theme`, and chooses Ops from the list.